The Sentry autofix host, the server in the `managed-agents/sentry-autofix` quickstart for Claude Managed Agents, runs an end-of-session recheck that fails closed. It closes the pull request with a comment in two cases: commits landed after the pull request opened and no longer pass inspection, or GitHub could not be read three times in a row. The first is possible only if revoking push access failed, logged as "could not revoke push access". Separately, an `open_pull_request` error "No commits between" means the push failed or went to another branch; a rejected push to the base branch is the protection working.